`roles/claude.user` and `roles/claude.admin` are Google Cloud IAM roles that mark two levels of access on Claude Models on Google Cloud (Anthropic managed). The first, granted on the project, is what an identity needs in order to make API calls. The second is required for organization-level routes, meaning paths that start with `/v1/organizations/`. It is also the single predefined role able to open the Claude Console, so holding `roles/claude.user` does not give Console access.